**Reading an issuer's inline JWK objects**

Inline JWK (JSON Web Key) objects for a federation issuer are exposed by the Anthropic Terraform provider as one value of type String. The attribute holding them is called `keys`, and nothing else sits beside it in its nested schema. To find it, look under `jwks.inline` on an item returned by the `anthropic_federation_issuers` data source.